"Be explicit about formatting preferences" is the method that Anthropic's article "Best practices for prompt engineering for 2026" (November 10, 2025) recommends for detailed control over how an AI formats its output. The article's sample instruction, written for reports and analyses, asks for clear, flowing prose in complete paragraphs. It reserves markdown primarily for inline code, code blocks and simple headings. Ordered and unordered lists are ruled out unless the items are truly discrete and a list is the best option, or the user explicitly requests a list.